**I tried to plan my paging as `page=1`, `page=2` and so on for List Memories in the Claude API. Is that how I get past the first batch of results?**

No, `page` isn't a page number. In the beta List Memories endpoint (`GET /v1/memory_stores/{memory_store_id}/memories`), the `page` query parameter is a string that takes the `next_page` value from the previous response. Omit `page` on the first request. If that response contains `"next_page": "page_MjAyNS0wNS0xNFQwMDowMDowMFo="`, send the value back to fetch the following page:

```bash
curl "https://api.anthropic.com/v1/memory_stores/$MEMORY_STORE_ID/memories?page=page_MjAyNS0wNS0xNFQwMDowMDowMFo=" \
    -H 'anthropic-version: 2026-10-21' \
    -H 'anthropic-beta: agent-memory-2026-07-22' \
    -H "Authorization: Bearer $ANTHROPIC_API_KEY"
```

Repeat with each new value. When `next_page` comes back as `null`, there are no more results and you can stop.